The onboard checklist of the `smb-onboard` skill, part of Anthropic's Small Business plugin in the GitHub repository anthropics/knowledge-work-plugins, contains connector-specific setup notes for two products, QuickBooks and HubSpot. Each note covers something one connector needs before its prove-value recipe, the first real run performed during onboarding, can go ahead. The checklist describes them this way: "These are technical steps one connector needs before its recipe can run. They are not preferences."